It is 2 a.m., and Hana, on call for a food delivery startup, sees the checkout service failing after an evening release. She needs to find the cause and then act quickly, perhaps by returning to the earlier version.

The Control Plane plugin for Claude covers both steps, according to its Claude marketplace listing. It diagnoses failures using four kinds of evidence: logs, events, metrics, and traces. Once the cause is examined, it can take one of three actions on a workload, meaning an app running on Control Plane: restart it, roll it back, or promote it. If the evidence points to the evening release, rolling back is the action that fits Hana's case. The listed order is diagnosis first, then action, and the plugin's tools include `diagnose_workload`.